A strategy consultant reviewing a draft stock report has two questions: how the company stacks up against rivals, and what happens if things go better or worse than planned. He wants to know which graphs address them.

Task 4 (Chart Generation) of the initiating-coverage skill in Anthropic's anthropics/financial-services repository gives each question a report section with two required charts. The Competitive & Market section contains chart_17 Market Share Breakdown and chart_18 Competitive Benchmarking, both drawn from the competitive landscape in the Task 1 company research. The Scenario Analysis section contains chart_13 Operating Metrics Dashboard and chart_14 Scenario Comparison, which sets out the Bull, Base and Bear cases; both come from the Task 2 financial model. A related visual, chart_16 Competitive Positioning Matrix, sits in the Company 101 section instead.